Luca automates design exports on a Mac and has two annoyances with Claude Code. He wants commands running in the sandbox to be able to send Apple Events, and his phone keeps buzzing with push notifications while he is sitting at the very computer doing the work.

Claude Code 2.1.181 added something for each. The `sandbox.allowAppleEvents` setting lets sandboxed commands send Apple Events on macOS. It is opt-in, so Luca has to turn it on himself. For the phone, the release added an environment variable, `CLAUDE_CLIENT_PRESENCE_FILE`. He points it at a marker file, and mobile push notifications are suppressed while he is at the machine. The two controls are configured differently: the Apple Events permission is a setting under `sandbox`, while the notification control is an environment variable whose value refers to the marker file.